A senior developer doubts AI coding assistants because he expects them to carry out whatever he proposes, flawed plans included. He asks whether anyone has reported otherwise.

Twilio's Michael Carpenter told Anthropic that pushback was one of the surprises of building the Feature Factory with Claude Code. In his account, which names no model version, the moments that mattered most were not perfect executions of instructions. They came when Claude said "this approach has three problems" and followed with evidence from the codebase.

Carpenter also described Claude catching something he had missed: a check that tested whether a property existed, when the property was always present and its value needed checking instead. His summary was: "That's not autocomplete. That's a colleague with perfect memory and infinite patience."